**`swapped`: what its absence means**

`swapped` is the word printed when root successfully replaces the settings folder on a Claude Desktop SSH host:

```bash
test -d /etc/claude-desktop-ssh.new &&
mv -fT /etc/claude-desktop-ssh /etc/claude-desktop-ssh.old &&
mv -fT /etc/claude-desktop-ssh.new /etc/claude-desktop-ssh && echo swapped
```

If these lines print neither `swapped` nor an error, `/etc/claude-desktop-ssh.new` wasn't there. Repeat every step of the repair, beginning with creating the new folder. If `mv` instead says that there is no `/etc/claude-desktop-ssh`, run only the last line:

```bash
mv -fT /etc/claude-desktop-ssh.new /etc/claude-desktop-ssh && echo swapped
```